**Which JSON-RPC server-error codes MCP reserves**

Codes from `-32020` through `-32099` in the JSON-RPC server-error range belong to the Model Context Protocol (MCP) specification itself. The lower block, `-32000` through `-32019`, is closed to new codes, although SDKs that already used values there were grandfathered. This split into a legacy block and a reserved block was set out in the specification revision of 2026-07-28, which called it the error code allocation policy.